**How to approach model choice and cost with the Claude 5.5 models**

The steps below arrange the practical topics of Anthropic's on-demand webinar "Building with the Claude 5.5 Family: Choosing the Right Model and Getting More from Every Token." The session is about selecting between Claude Opus 5.5 and Claude Sonnet 5.5 and reducing cost per task, and Anthropic's Applied AI team leads its hands-on part.

1. **Build evals from your own tasks.** An eval is a test of a model's output, and a collection of them forms an eval suite. The Applied AI team shows how to construct one from your own tasks.

2. **Use the suite to choose a model.** The webinar teaches comparison by cost per task. Among the matchups that it covers is a smaller model running at higher effort against a larger model running at lower effort.

3. **Hill-climb on quality.** Hill-climbing means making repeated improvements and checking them against a measure. The Applied AI team shows how the same evals serve this purpose.

4. **Bring cost per task down.** Three methods are presented:
   - effort levels
   - prompt caching
   - orchestration, where Opus 5.5 does the planning and Sonnet 5.5 does the execution

5. **Keep the suite.** The webinar also shows how to reuse an eval suite as new Claude models ship, so the tests written for Opus 5.5 and Sonnet 5.5 can be applied to later releases.